**Handing off the chores around shipping code**

Release notes can be drafted from git history by naming two versions, as in `compare v2.3.0 to v2.4.0 and draft release notes grouped by feature, fix, and breaking change`. A branch with merge conflicts can be resolved along with an explanation of what was kept from each side. A commit can get a generated message summarizing the work, and a GitHub Actions workflow can be written from a description of what it should do. Each of these takes a plain-language prompt to Claude Code.